If you test Claude's Google Cloud access from a direct message with `@Claude`, the test fails regardless of how the Google side is set up. A direct message is a personal session, and personal sessions don't get federated access. Only agent sessions do, and a Slack channel is the example of one. This limit covers every Claude Tag federated connection, and the Google Cloud identity connection, which admins add under **Cloud roles** on the **Federated agent access** page, is one of them.